**Can Claude's returned `message` go straight back into my params in Rust, or must I convert it first?**

It goes in as is. Anthropic's beta Rust SDK for the Claude API extends a conversation through `add_message`, called twice in a chain: once with the message Claude returned, and once with the next user turn.

```rust
let message = client.messages().create(&params).await?;
let params = params
    .add_message(message)
    .add_message(MessageParam::user("Now make it shorter."));
let message = client.messages().create(&params).await?;
```

Inspect the reply before you append it, though. Three kinds should stay out of the history: a reply with nothing in it, a reply that was refused, and a reply that got cut off in the middle of a tool call.